**One streamed tool call, moment by moment, in a TypeScript manual loop**

Follow a `write_file` call from the Claude API through a TypeScript loop written without the tool runner. The tool sets `eager_input_streaming: true`, so the API forwards its input without validating it.

*While fragments arrive.* After `content_block_start`, `input_json_delta` events carry pieces of the input. Nothing is executed yet.

*At `content_block_stop`.* The SDK now materializes the input. If the JSON cannot be parsed at all, the error rejects the pending await: the `for await (const event of stream)` loop, or `await stream.finalMessage()` in code that skips event iteration. A single guard should surround both.

*Once the final message is in hand.* `stop_reason` decides the next move. `max_tokens` calls for a retry with a larger limit, `model_context_window_exceeded` for a shorter conversation, and `pause_turn` for continuing the turn. `refusal` and `schema_enforcement_failed` end the attempt. None of these runs a tool.

*On `tool_use`.* The input is validated, and a schema failure is handled exactly as invalid JSON would be. Here `toolUseId` and `rawInput` are the application's variables for the block's ID and the input text it received:

```ts
const parsed = schema.safeParse(block.input);
if (!parsed.success) {
  results.push({
    type: "tool_result",
    tool_use_id: toolUseId,
    is_error: true,
    content: JSON.stringify({ INVALID_JSON: rawInput }),
  });
}
```

The tool is skipped for that block, and Claude receives the error result so it can retry. `JSON.stringify` escapes any quotes in the bad input, which string concatenation would not do. A Python manual loop performs the validation step with a pydantic model or explicit type checks.